Answering a customer's question can mean checking several places and judging how far the result can be trusted. Anthropic's Customer Support plugin has a command that combines information from multiple sources and scores its confidence. An illustrative example in the plugin's README, about whether a platform supports SSO with Okta, shows a search across docs, the knowledge base, previous conversations and the web, ending in an answer that states a confidence level and attributes its sources. That command is `/research`.